**A tool parameter that ends midway**

Suppose Claude Opus 5.6 (`claude-opus-5-6`) is streaming a long poem into the `lines_of_text` parameter of a `make_file` tool with fine-grained tool streaming on, and the JSON breaks off partway through the array. One cause is that the response reached its token limit. The client can then either fix up the partial input or send the request again with a larger limit. To tell whether this happened, read the Messages API response's stop reason and look for `max_tokens`.